**Prefix check example: the dated system prompt**

The prefix check fails when the `system`, `tools`, or messages ahead of a returned thinking block have changed, on Claude models with preserved thinking. A system prompt containing today's date shows how easily that happens. Once midnight passes, the date differs, the prefix of the conversation's existing thinking differs with it, and that thinking becomes invalid, so the next Claude API request can fail. The append-only fix leaves the system prompt as it was and gives the new date in a message at the end.